Consider a sandbox script in which one agent calls the Claude API to give a task to a second agent, and the call has to leave a `limited` sandbox in Claude Managed Agents (beta). If the second agent can't run in the organization running the session, or shouldn't see the first agent's files or vault credentials, make the call through a custom tool or from your own servers. When both agents can run in that organization and sharing a single sandbox is safe, you can use multiagent orchestration.